Gideon administers identity systems for a university library. He is happy for AI clients from a few known publishers to connect to the catalog, but he would like to decide acceptance by which web domain a client's self-description comes from, and he wonders whether that breaks compatibility with the standard.

It is allowed. The Model Context Protocol (MCP) authorization specification (2026-07-28) says authorization servers, the services that issue access tokens, MAY implement domain-based trust policies for accepting Client ID Metadata Documents, which are the client metadata documents those servers fetch. Because the keyword is MAY, such a policy is optional, and Gideon's server conforms on this point with or without one. To build it, he follows Section 6.4 and Section 6.8 of the OAuth Client ID Metadata Document specification, where these policies are described.